**Confining a credential to one shared Slack channel**

A credential meant for a shared or external Slack channel shouldn't be usable from the rest of Slack. After narrowing the connected account to the content that channel needs, a Claude Tag admin isolates the credential so Claude can use it in that channel alone. The recommended way is a dedicated bundle holding just that credential, with the single channel as the only entry in the bundle's **Where it applies** list, which leaves it unavailable anywhere else.